**Is it OK to paste a real credential into a Claude Code deny rule?**

*I want Claude Code to stop using one particular access token, so I was going to paste the token itself into a deny rule. Only the permission system reads those rules anyway, right?*

No, leave the token out. Auto mode is the Claude Code mode that replaces routine permission prompts with a classifier that reviews tool calls. In that mode, Claude can read the deny rules in your settings, which lets it avoid actions that would be blocked. Claude can also quote a rule in its replies, so a secret written into rule text could show up in the conversation. Describe the forbidden action in words, and keep secret values out of the rule.